**Primary Owner (Claude Team and Enterprise plans)**

Primary Owner is one of the four built-in roles in a Claude Team or Enterprise organization, and each organization can have only one. The Primary Owner seat uses one of the plan's licenses. This role doesn't have to belong to a particular person: the organization's Primary Owner can be a service account that isn't tied to an individual user.